**Glossary: the identifiers in a Claude Rate Limits API entry**

An entry returned by the Rate Limits API, an Admin API feature of Claude Platform, carries several identifiers that are easy to confuse.

**Rate limit group.** A set of traffic that shares limits, such as a family of models (`model_group`), `batch`, or `web_search`.

**Top-level `id` (organization endpoint).** The identifier of the group's entry. This is the value that fills `{rate_limit_id}` in `POST /v1/organizations/workspaces/{workspace_id}/rate_limits/{rate_limit_id}`, the Set Workspace Rate Limits endpoint. The workspace list endpoint returns it under the name `rate_limit_id`, for example `rlt_01NwFawrTvAijwqn8AjKVBPS`. These IDs vary between organizations.

**`group.id`.** An ID nested one level down and prefixed `rlg_`, such as `rlg_01Hq7YkP3mZ9dTwRx4cVbN2s`. It is not the ID that the set endpoint expects.

**`workspace_id`.** The workspace being read or changed, such as `wrkspc_01JwQvzr7rXLA5AGx3HKfFUJ`. The set endpoint replies 404 when it can't find the workspace, and also when `rate_limit_id` names a group that this workspace can't use. An archived workspace produces a 400 instead, the same status as an invalid request.

**`models`.** Every model ID and alias that counts against the group. Dated IDs (`claude-sonnet-4-5-20250929`) and undated aliases (`claude-sonnet-4-5`) are both listed. Whatever model string an application sends to the Messages API can be found in exactly one `model_group` entry, which makes this field the route from a model name to its limits. The list is limited to models that the organization has access to, so two organizations can see different members for the same group. On a batch entry the field is `null`.

Writes through the set endpoint aren't offered on Claude Platform on AWS.